**Ledgers in business-pulse**

The business-pulse skill, which writes a one-page business snapshot in Anthropic's small-business plugin, accepts any of five ledgers: MYOB, NetSuite, QuickBooks, Xero or Zoho Books. Whichever is connected feeds the Cash & Finance section of the snapshot. The skill treats the five as peers and points to `../../shared/connector-neutrality.md` on that point. If two ledgers are connected, the owner names one of them as the source of record for totals.